The "Video SDK Web 5-Minute Preflight Runbook" is a checklist in the video-sdk skill of the Zoom plugin, stored at `skills/video-sdk/web/RUNBOOK.md`. It opens with the instruction "Use this before deep debugging." The Zoom plugin that contains it is a Claude plugin for planning, building and debugging Zoom integrations, and it sits in the partner-built folder of Anthropic's knowledge-work-plugins repository on GitHub, so the runbook's full path there is `partner-built/zoom-plugin/skills/video-sdk/web/RUNBOOK.md`.